**Scheduling work that depends on a skill stored on your machine**

Whether a scheduled task can use a personal skill, one kept in `~/.claude/skills/` under your home directory, depends on the kind of task. Cloud scheduled tasks can't, because they are Claude Code cloud sessions, and cloud sessions, like Cowork sessions, don't read that folder on your machine. A task that runs locally does load it. The scheduled tasks that run locally, and so pick up those personal skills, are Desktop scheduled tasks.